A contract-review tool marks each new message with a caching breakpoint. The developer worries that when an old conversation is sent again, all those past markers will pile up in one request, so he is about to write a function that strips them.

With the SDK thread helper for message threads, the beta Claude API feature that keeps a conversation on the server, that function is unnecessary. Whenever the helper sends earlier turns again, it leaves out their `cache_control` breakpoints. Two examples are a replay, where the full conversation goes out in a new create request, and the first turn of a fork, a copy of the thread made with `thread.fork()` in Python.

Everything else is left alone. His newest messages, `system`, `tools`, and the top-level `cache_control` are sent exactly as he supplied them.